**Briefing: where example workflow commands stop, ask, or hand off**

The example Claude Code slash commands in advanced-workflows.md (a reference of the command-development skill, in the plugin-dev plugin of Anthropic's claude-plugins-official repository) mark the points where the user steps in or another command takes over. Four examples show different ways of doing it.

**PR review.** This command fetches PR details, reviews files for code quality, tests and documentation, runs checks (tests passing, no merge conflicts, CI/CD successful), and provides feedback. After those four steps the user chooses between approving the PR, requesting changes, and leaving comments only.

**Test-failure analysis.** As a pipeline command, meaning one that processes output from previous commands, it reads test output and notes that `/test-all` should be run first if it hasn't been. It categorizes failures as flaky, consistent, or new vs existing, ranks them by impact, frequency and effort, and gives each one a root cause hypothesis, a suggested fix approach and an estimated effort. Its closing menu offers to fix the highest-priority failure, generate detailed fix plans for all, or create GitHub issues for each.

**Conditional deploy.** Failing tests halt this command so they can be fixed first. Deploying from main or master requires approval, a feature branch triggers a warning about the target, and a hotfix is fast-tracked. The environment argument `$1` sets the level of checking: extra validation for 'production', the standard process for 'staging', minimal checks for 'dev'.

**Staged deployment.** `/deploy-test`, with `allowed-tools: Read, Bash(npm:*)`, reads `.claude/deployment-state.local.md`, runs ``!`npm test` `` as inline Bash, and updates the state to 'tested'. It hands off by telling the user to run `/deploy-build`, which is followed by `/deploy-execute`.